**I'm new to retail QA and trying to picture this. What does Claude actually do inside Lotte Homeshopping's Moni assistant?**

Anthropic's case study lists four jobs for which Moni, Lotte Homeshopping's AI assistant for product partners, relies on Claude. It automatically analyzes and interprets guidance documents and test reports. It delivers consistent QA (quality assurance) guidelines and responses across all partner interactions. Routine inquiries that previously required human specialists are now handled by the assistant. Finally, it provides 24/7 support, which the case study says eliminates delays in partner communications. Test reports matter here because partners need to verify them, along with documentation and regulatory compliance markings, before a Lotte Homeshopping product can go live.